**The detail sentence in the thinking block prefix check error**

The prefix check error on the Claude API, a 400 saying a thinking block is "bound to a different conversation", can end with a sentence describing the change. Where the API can tell, it names `system`, `tools`, the first differing message or block, missing or new content, or an earlier thinking block that is absent or out of order. The change itself sits before the first block the API names. Use this sentence for debugging only, since its wording can change and code shouldn't match on it. The error occurs on models with preserved thinking, such as `claude-sonnet-5-6`.